# Design Note: Why Deleting a Moved Design System Is Risky

A design system moved from standalone Claude Design into Claude exists twice: as an artifact in Claude and as the original in the standalone version, which is read-only for everyone. The two are not kept in step. Changes someone kept making to the original did not move and must be redone in Claude, and a later move does not refresh the artifact.

That can tempt people to delete the artifact and start over. Three points weigh against it.

**Deletion loses work.** The artifact's link, version history, and comments are removed, along with any changes or sharing made in Claude.

**Bulk moves won't restore it.** Moving many projects at once, including with "Move everything," passes over a design system that has already moved, whether or not its artifact still exists.

**Some deletions are final.** The design system can't be moved again after its artifact is deleted in any of these cases:

- Its owner has left the organization.
- Someone other than the owner would be doing it. An admin or the Primary Owner can delete the artifact but can't move the design system.
- Artifacts, Design systems, or Claude Design is off for the organization or for the owner's role.
- A payment is past due.
- The account is on the Free plan.
- The organization has the HIPAA-ready configuration.

The first case is easy to miss. A moved design system normally keeps its owner and the people it's shared with, but the Primary Owner becomes the owner when the original owner has left. That Primary Owner should leave the artifact in place. Anyone unsure should contact support before deleting.